Why did the new variant win? If an eval for a Claude-powered app gives back only a score difference, that question has no answer, and the unexplained gain may not generalize. Prefer an eval that exposes the cause, for example through a trace of tool calls or an artifact that the variant wrote and later reused. In eval hill-climbing, this quality is called an inspectable mechanism, and the unexplained difference is a black-box delta.